**`results.jsonl` and `traces/<id>_rep0.json` in a grading pilot**

`results.jsonl` rows and `traces/<id>_rep0.json` files are the form that pilot cases take in the `/claude-api build-eval` workflow, which builds an eval for a Claude-powered app. A pilot is a small batch of graded cases used to review the grading method. Both are written under the flow's baseline directory:

```
.claude/hillclimb/<flow>/baseline/results.jsonl
.claude/hillclimb/<flow>/baseline/traces/<id>_rep0.json
```

The report builder is then run on the flow directory. It produces `report.html`, which is where the pilot gets reviewed.